Pasting a line that contains a session's name could let something in that name run. To prevent this, Claude Code 2.1.299 switched the resume command it shows on exit to the session ID. The release also dealt with terminals too narrow for the long flags when a worktree session ends, and in that case the resume line falls back to the short flags `-w` and `-r`.